Two options must always be supplied, one is often needed, and five are conditional. The mandatory pair is `clientId` and `clientSecret`; the frequently required one is `webhooksSecretToken`; and the conditional set consists of `accountId`, `installerOptions`, `receiver`, `port` and `tokenStore`. These are the configuration options for a Zoom Rivet module client, as the rivet-sdk skill in the Zoom plugin (anthropics/knowledge-work-plugins repository) groups them.